Sun-hee does firmware work on a Windows laptop but keeps her code inside WSL. Her company limits which folders Claude may work in, and her Claude Desktop Code session won't start in her repository inside the Linux distribution.

The limit is the `allowedWorkspaceFolders` setting, and WSL sessions under it have specific requirements. A session starts only in or below a folder that an entry names inside the distribution. Such an entry begins with `/` or `~`, and `~` there means the home of the distribution's user. If her repository lives under that home, her administrator can add an entry such as `~/firmware`, and sessions can then start in that folder or beneath it.

The session also needs the `bubblewrap` and `socat` packages installed in the distribution itself. Her app version matters too: before Claude Desktop 19.28495.1, every WSL session is refused while `allowedWorkspaceFolders` is set.